Raindrop's description on Anthropic's partner list for Claude OpenTelemetry traces is agent monitoring and simulations. LangSmith is on the same list as an agent engineering platform. Both accept the OpenTelemetry Protocol (OTLP), so the Claude API and the Anthropic SDK can send them traces of Messages API requests, tool uses and Managed Agents sessions. A trace is the whole record of a single request as it passes through your system.